`IZoomVideoSDKRawDataPipeDelegate` is a two-callback interface in the Zoom Video SDK for Windows. The first callback, `onRawDataFrameReceived`, is passed a `YUVRawDataI420*`, the SDK's raw video frame type. The second, `onRawDataStatusChanged`, is passed a `RawDataStatus`, an enum whose only values are `RawData_On` and `RawData_Off`. The declaration appears in the Windows API reference of the partner-built Zoom plugin in anthropics/knowledge-work-plugins.

```cpp
class IZoomVideoSDKRawDataPipeDelegate {
public:
    virtual void onRawDataFrameReceived(YUVRawDataI420* data) = 0;
    virtual void onRawDataStatusChanged(RawDataStatus status) = 0;
};

enum RawDataStatus {
    RawData_On,
    RawData_Off
};
```